A DevOps engineer blocks key files on a network share with a wildcard rule. An hour into the sandboxed session a colleague adds a new key file, and she asks whether the rule covers it.

It does not. In Anthropic Sandbox Runtime (srt), whose Windows support is alpha, glob patterns such as `\\server\share\*.pem` are expanded to concrete paths at `initialize()` time, so a matching path that appears later is not covered. Directory targets work differently: they are supported, and their access control entries (ACEs) inherit to the whole subtree.

A pattern is walked from the literal directory it starts with. That can be a drive root, as in `C:\Users*\.ssh\*`, or the root of a share, as in her rule. She should be careful with `**` right below such a root, because it lists the whole volume.